**Scope of the model training setting on Claude consumer plans**

The model training setting for Claude consumer plans, labeled "Help Improve Claude", applies to two kinds of activity: chats and coding sessions. On plans such as Free, Pro and Max, this includes Claude Code use from an account on one of those plans. Turning the setting off keeps new activity of both kinds out of future model training, although conversations that Anthropic's safety classifiers flag may still be used for trust and safety purposes.